**When a rewind leaves symlinks alone (TypeScript Agent SDK)**

A file rewind can pass over some tracked paths, such as symlinks, for link safety. An app built on the TypeScript Agent SDK can find out how many paths `rewindFiles()` skipped for that reason and tell its user. The count is available from Claude Code v2.1.216 onward, and it's optional, so check that it exists before using it. It appears in the `skippedLinks` field of `RewindFilesResult`.

```typescript
function warnAboutLinks(result: RewindFilesResult) {
  if (result.skippedLinks) {
    console.log(`${result.skippedLinks} paths skipped for link safety`);
  }
}
```